Earlier in a chat, a nursing student told Claude her name and email address. Now she is filling out a scholarship form and does not want to retype what she already said, nor be asked about something called `Field_7`. The AI-assisted approach of `/pdf-viewer:fill-form`, a command in the PDF Viewer plugin from Anthropic's knowledge-work-plugins repository, gives Claude two options for each field.

Claude can infer the value from conversation context, as with a name, date or email. Otherwise it asks the user, describing the field by its visual label, meaning the text printed beside it on the page. The command's example wording is "the 'Date of Birth' box on page 1". For the student, Claude would use her name and email from the conversation and ask about the remaining boxes by their printed labels.